Diego builds dashboards for a recruiting agency and wants to fetch several pieces of Zoom data in one query instead of calling many endpoints. He looks for a query endpoint under `/v2/`, finds none, and also hopes that bundling will cut his quota use.

Zoom's GraphQL API, an alternative query API in beta, answers the first need. The Zoom plugin's `build-zoom-rest-api-app` skill in anthropics/knowledge-work-plugins notes that it lives at `/v3/graphql`, not under `/v2/`. It is a single endpoint, and it uses cursor-based pagination.

His quota hope does not hold. The skill states that GraphQL rate limits apply per field, with each field counting as one REST-equivalent call, so packing fields into one query does not make them count as one request. Diego should budget by field. The skill's `examples/graphql-queries.md` covers queries, mutations and pagination.